Halfway through the wait for Anthropic's decision on its OAuth app, a genealogy-research site realizes that it never sent in its connector. The developer wonders whether the only choice is to wait for this review to end.

There may be a way in. For an app that uses signing in with Claude (a beta) and is already in review, **Submit for review** under **Connectors** on the app's **Settings** tab in the Claude Console might be available. If so, the developer uses it from the organization's default workspace to add the connector to the same review.

This replaces only one step: selecting connectors under **Include your connectors** while publishing. The site still tests the connector first, shows its Claude sign-in button to everyone as soon as the app is **Active**, and checks the connector's status, since approval of the app doesn't guarantee approval of the connector.